**The agent answered without seeing the photo**

Rosa's property-management app sends tenants' repair photos, by URL, to an agent on Claude Managed Agents (beta, Claude API). One reply discussed the tenant's text but ignored the picture of the leak, and nothing had crashed.

The explanation is in the session's error events:

```
GET /v1/sessions/{session_id}/events?types[]=session.error
```

An event there has `error.type` set to `media_download_failed_error`. The agent went on without an image or document because its URL could not be downloaded.

For this type, `retry_status`, the field that tells the client what to do next, is always `retrying`, since the session keeps running without the content block. The reply Rosa saw was produced without the photo. She now watches for this error type so that her app can flag such replies and check the link.